**Quick check: the Agent Battle workshop code is Apache-licensed, correct?**

Correct. The Agent Battle materials in Anthropic's `anthropics/cwc-workshops` GitHub repository are licensed under Apache 2.0, and the workshop README points to the `LICENSE` file for the terms. Agent Battle is a workshop demo, and it is not maintained and not accepting contributions. Security issues go to security@anthropic.com, with no commitment to fixes or timelines. The Minecraft trademarks, characters and game are the property of Microsoft / Mojang. The workshop is not an official Minecraft event, and Anthropic is not affiliated with, endorsed by or sponsored by Microsoft / Mojang.